Viktor administers Claude Code on 300 laptops, and not all of them are up to date. A colleague's draft of the managed settings file uses shorter-looking key names for the company's plugin catalogs. It works on the colleague's machine, but the oldest laptops act as if those lines weren't there.

The draft uses aliases. On Claude Code v2.1.232 or later, `additionalMarketplaces` stands for `extraKnownMarketplaces`, which registers plugin marketplaces, and `allowedMarketplaces` stands for `strictKnownMarketplaces`, which governs the marketplaces users can install plugins from. In any settings file that accepts the canonical key, Claude Code reads the alias exactly as it reads that key.

Earlier versions ignore the aliases. For a file that older versions also read, such as managed settings for a fleet with mixed versions, Viktor should keep the canonical spellings `extraKnownMarketplaces` and `strictKnownMarketplaces`.